**Q: We're building an agent on Claude and want two things: answers based on current information, and fewer tokens spent on page clutter. Does Tavily address either?**

According to Tavily's Claude marketplace listing, it addresses both. The listing says you can use Tavily to ground answers in live data, meaning Claude's responses rest on information fetched from the web in real time. It also says Tavily can optimize token usage by extracting relevant content: the connector pulls out the parts of a page that matter, so tokens, the units of text a model processes, go to useful material. Both are uses that the listing itself names, and it states no specific amount of token savings.